## Cloud versus self-hosted: where memory stores behave differently

A Claude Managed Agents session can attach memory stores whether its environment is `config.type: "cloud"` or `config.type: "self_hosted"`. On cloud, Anthropic mounts a live FUSE filesystem. On self-hosted, the SDK worker (`EnvironmentWorker`, in the Python, TypeScript or Go SDK) downloads a working copy and keeps it in sync. Self-hosted memory stores are not available on Claude Platform on AWS or Claude Models on Google Cloud (Anthropic managed).

| Aspect | Cloud | Self-hosted |
|---|---|---|
| Mount path | Under `/mnt/memory/` | The same path |
| Memory versions, redaction, Console viewing and editing | Available | Work as on cloud |
| Another running session sees a write | Almost immediately | After both sessions have synced |

**Paths match.** The directory name comes from the store's name and cannot be set: "User Preferences" lands at `/mnt/memory/user-preferences/`. The session's system prompt describes the location to the agent. To download the store, the worker authenticates with the per-session `secret` on the work item it claimed.

**Authority stays with Anthropic.** The files in your sandbox are a copy, and the store on Anthropic's side is still the source of truth. Memory reads and writes show up in the event stream as ordinary tool events.

**Timing differs.** A self-hosted worker reconciles after tool calls, and no more than once per sync interval, which defaults to 15 s. Each pass uploads the files the agent changed and writes remote changes to disk. A note saved by session A therefore has to be uploaded by A's worker and then pulled by B's worker before session B can read it, which typically takes well under a minute.